**Q: Format of an is-this-a-problem DM reply to a PM?**

In the product-legal plugin of Anthropic's claude-for-legal repository, the is-this-a-problem skill gives this short form for an in-the-flow Slack direct message to a product manager:

```
[✅ Fine | ⚠️ Needs a look | 🛑 Hold]

[One sentence: the call and why.]

[If ⚠️: what the look involves, how long]
[If 🛑: who to talk to, when]
```

The first line is one of three verdicts, and a single sentence follows with the call and the reason for it. The last two lines are conditional. A ⚠️ Needs a look reply explains what the look involves and how long it takes, while a 🛑 Hold reply names who to talk to and when.